Letting a 400 error surface is sometimes the intended outcome. After a Claude refusal in which tools already ran on the server, the only retry left once the credit token is rejected is one without it, and that retry would execute the tools a second time. The application gets the error and can display the cost or ask first. A Python check detects the case:

```python
types = {block.type for block in response.content}
tools_ran = not types.isdisjoint({"server_tool_use", "mcp_tool_use"})
```

Under the fallback credit beta (header `fallback-credit-2026-07-01`), those two block types cancel the no-token retry.